`workspace-$SANDBOX` is the persistent volume claim that a temporary pod mounts read-only when a self-hosted Claude Managed Agents sandbox on Kubernetes has no pod. Install `jq`, set `$SANDBOX` to the sandbox's name, and use the environment's namespace after `-n`. The pod, `copy-workspace-$SANDBOX`, is built from `.spec.podTemplate.spec` and deleted after `tar` runs:

```bash
kubectl -n cma get sandbox "$SANDBOX" -o json | jq --arg volume "workspace-$SANDBOX" '{
  apiVersion: "v1", kind: "Pod", metadata: {name: ("copy-" + $volume)},
  spec: (.spec.podTemplate.spec | {
    runtimeClassName, nodeSelector, tolerations, imagePullSecrets, securityContext,
    automountServiceAccountToken: false, restartPolicy: "Never", terminationGracePeriodSeconds: 1,
    containers: [.containers[] | select(.name == "worker") | {
      name: "copy", image, resources, securityContext, command: ["sleep", "3600"],
      volumeMounts: [.volumeMounts[] | select(.mountPath == "/workspace") | .readOnly = true]}],
    volumes: [{name: "workspace", persistentVolumeClaim: {claimName: $volume, readOnly: true}}]})}' \
  | kubectl -n cma create -f - &&
  kubectl -n cma wait "pod/copy-workspace-$SANDBOX" --for=condition=Ready --timeout=5m &&
  kubectl -n cma exec "copy-workspace-$SANDBOX" -- tar -C /workspace -cf - . > "$SANDBOX.tar"
kubectl -n cma delete pod "copy-workspace-$SANDBOX"
```